Three questions help when choosing how to run a multi-step job in the Claude Agent SDK. Does the task exceed one context window? Must verification happen because the structure requires it? Will the orchestration be worth saving for later use? A yes to any of them favors a dynamic workflow, where a script coordinates the agents, over one agent alone or a lead agent with subagents. It consumes more tokens and, in Python, requires `claude-agent-sdk` 0.2.90 or newer.